An engineer at a garden tool company has found an old US patent that resembles her new pruner, and she asks whether it is still alive. The fto-triage skill, the freedom-to-operate first look in the ip-legal plugin of Anthropic's claude-for-legal repository, points to two checks.

First comes the expiration date. According to the skill, it should be taken from USPTO PAIR, PatentCenter or the foreign equivalent, with attention to term adjustments, term extensions and terminal disclaimers.

Second is maintenance fee status. The skill states that a US patent that has failed a 3.5-, 7.5- or 11.5-year maintenance fee is expired and not a bar to the product.

Even when the patent appears expired, the triage does not settle the matter. The skill leaves it to an attorney to confirm in-force status.